**"Web researcher" named in the lead's `system` prompt**

"Web researcher" is the worker's `name`, and the lead's `system` prompt uses that name when it sets out how to delegate in a Claude Managed Agents (beta) research session. The prompt assigns each independent, reading-heavy question to the worker, one self-contained task per spawn, with several running in parallel. It also says when to switch to a workflow run: once there are more questions than a few spawns can cover. This Python string is the delegation part of the lead's `system` argument.

```python
system = (
    "Plan the work. Delegate each independent, reading-heavy question to Web researcher, "
    "one self-contained task per spawn, several in parallel. When there are more questions "
    "than a few spawns can cover, start a workflow run that gives each to Web researcher."
)
```